While flipping through the small previews of her deck, a nonprofit fundraiser hit Backspace by accident and the donor summary slide vanished. In Claude Slides, the presentation template for Claude artifacts on all plans, that is how the list of thumbnails works: Delete or Backspace on a thumbnail deletes the slide right away. Cmd+Z on a Mac, or Ctrl+Z on Windows, brings it back. A deck always keeps at least one slide.

To browse by keyboard, she presses F6 until she reaches the list of thumbnails. The Left and Right arrow keys move between slides and show each one in the editor as she goes. Home jumps to the first slide and End to the last. Once she finds the slide to work on, Return (Enter on Windows) moves her onto it in the editor.